**Losing access to saved Claude chats**

Saved chats become unreachable to their owner once the consumer Claude account that holds them is removed, and the removal cannot be reversed. A Claude Free user with months of conversations would lose access to all of them, and the same holds on Pro and Max. The action that has this effect is "Delete Account," found under Settings and then Account, which Anthropic describes as permanent.